**When Office stops responding mid-request**

Office freezes partway through a request, and what you do depends on what Claude for M365 shows. While Claude is still waiting on the step, hold off and avoid repeated clicks. If the wait limit passes, Office may be working on that step even though Claude has stopped waiting, so give it time to respond, save your file, and request a smaller step. Claude reports this second situation as a timeout.